**What can I manage on a Claude Tag bundle from Go, beyond the bundle itself?**

*I found `ClaudeTag.Bundles` in the Anthropic Go SDK. Is there anything nested under it, or is that the whole surface?*

There are five nested resources, all in the beta part of anthropic-sdk-go under `client.Beta.Organization.ClaudeTag.Bundles`: `Plugins`, `Repositories`, `Credentials`, `Domains` and `Targets`. Each one maps to a path segment below `/v1/organizations/claude_tag/bundles/{bundle_id}/`, where `{bundle_id}` identifies the bundle:

```text
Bundles.Plugins       /v1/organizations/claude_tag/bundles/{bundle_id}/plugins
Bundles.Repositories  /v1/organizations/claude_tag/bundles/{bundle_id}/repositories
Bundles.Credentials   /v1/organizations/claude_tag/bundles/{bundle_id}/credentials
Bundles.Domains       /v1/organizations/claude_tag/bundles/{bundle_id}/domains
Bundles.Targets       /v1/organizations/claude_tag/bundles/{bundle_id}/targets
```

So a bundle's domains, for example, are reached through `client.Beta.Organization.ClaudeTag.Bundles.Domains`. The five resources do not all offer the same methods, so check each one before assuming a call exists.